**Cloud sessions and saved workflow results**

A Claude Code cloud session also stores a dynamic workflow run's results with the session's conversation history. A dynamic workflow is a script Claude writes to orchestrate many subagents. Because the conversation history survives when the session's VM is reclaimed, the results survive too. Reopen such a session, ask Claude to relaunch the workflow, and the agents that completed still return their saved results.